**Get Cost By Dimension: minimal curl request on the Claude API**

Get Cost By Dimension is a beta Claude API endpoint that returns cost in USD across a date range. A minimal call passes `starting_at`, the inclusive start of the range, along with the version header, the beta header and a bearer key:

```bash
curl -G https://api.anthropic.com/v1/organizations/analytics/cost \
    -H 'anthropic-version: 2026-10-21' \
    -H 'anthropic-beta: analytics-usage-cost-2026-08-24' \
    -H "Authorization: Bearer $ANTHROPIC_API_KEY" \
    -d 'starting_at=2026-09-01T00:00:00Z'
```

The key must be an API key with the `read:analytics` scope or an Admin API key. Organizations with HIPAA readiness enabled cannot use the endpoint and receive a 400 error.